A parser or database column that rejects `null` can trip over Claude Enterprise cost and usage reports. For data from November 1, 2026 (UTC), three fields may arrive without a value: `context_window`, `product` and `model`. Loosen the integration so that it takes `null` there. The change was announced on December 22, 2026, and it applies to the Claude Enterprise Analytics API as well as the Usage and Cost Analytics API.